**Q: Monorepo here. Our lint skill lives at `packages/foo/.claude/skills/lint/SKILL.md`. In Claude Managed Agents the agent ran `cat` on files in that package and still didn't see the skill. What gives?**

Nested skills are found lazily, and `cat` is not the trigger. At session start only the root `.claude/skills/` directory is announced to the agent, so `lint` is absent at first. Once the agent opens a file under `packages/foo/` with the built-in `read` tool, the harness notices the nested `.claude/skills/` directory and surfaces `lint` for the rest of the session. Reading that same file through bash does not cause the discovery; only `read` does.

Repository skills need an Anthropic-hosted (`anthropic_cloud`) environment and the `managed-agents-2026-04-01` beta.